**`spinnerTipsEnabled` and other Claude Code 1.0.112 additions**

`spinnerTipsEnabled` is a Claude Code setting for disabling spinner tips, added in version 1.0.112 of Anthropic's agentic coding tool. In that release, SessionEnd hooks gained support for `systemMessage`, and transcript mode (then opened with Ctrl+R) began showing the model used to generate each assistant message.

```
spinnerTipsEnabled
```